**Giving `web_fetch` and `web_search` access to a host under `limited` networking**

To let a Claude Managed Agents agent search or fetch from a particular host in a cloud environment with `limited` networking, put that host in `allowed_hosts`. Be aware that the sandbox then gains access to the same host, since one list serves both. Two other networking options might look as though they would help, but they contribute no hosts to `web_fetch` or `web_search`. Those options are `allow_mcp_servers` and `allow_package_managers`.